**I always use `opus` as my model in Claude Code. If our Enterprise admin disables the Opus version it normally points to, does the alias stop working?**

That depends on whether any other Opus version remains allowed. `opus` is a model family alias, a short name that resolves to a version in the family. When organization model restrictions (Claude Enterprise, Claude Code v2.1.187 or later) block its usual model and another version is permitted, Claude Code picks the newest permitted version of that family. When every version is restricted, `/model opus` is rejected. If you set the alias through `--model`, `ANTHROPIC_MODEL`, or the `model` setting instead, the session starts on an allowed model. Other family aliases behave the same way.